A new hire on a bank's internal tools team is asked to automate the removal of team-level Plugin settings. Before writing any code, she has to file a request for credentials and needs to say precisely what kind of key the job requires.

Her automation will call Remove Plugin Installation Setting, `DELETE /v1/organizations/plugins/{plugin_id}/installation_settings/{target}`, in the Plugins API for Claude Enterprise organizations. The credential this endpoint accepts is an Admin API key that carries the `write:plugins` scope, so her request should name both the key type and that scope. She then sends the key as a bearer token:

```bash
-H "Authorization: Bearer $ANTHROPIC_API_KEY"
```

Here `$ANTHROPIC_API_KEY` holds the Admin API key. The endpoint is unavailable to Claude Platform (Claude Console) organizations and to organizations with HIPAA readiness enabled.